`error.details.error_code` holds the refusal code when `/v1/messages` rejects a request that tried to bill a linked customer. In Linked billing (beta), such a request has `bill_to` set to `"user_profile"` in its `billing_policy`. The Claude API handles it by charging the customer or by refusing it, and the cost never shifts to your own organization as a fallback.